Anthropic's Claude Code Analytics API, one of the Admin API endpoints, has a narrow scope. It reports Claude Code usage only when that usage ran on the Claude API and was authenticated against your Claude Console organization. Each record carries a `customer_type` dimension set to either `api` or `subscription`, and the scope is the same for both values. A record marked `subscription` still describes activity tied to the Console organization. Organizations using Claude Platform on AWS should view Claude Code usage on the **Usage** page in the Claude Console instead.